Idle threads still occupy a slot in a Claude Managed Agents (beta) session, which allows at most 25 child threads at a time. Threads that belong to an advisor or to a workflow run don't use up that allowance. This cap, along with delegation being just one level deep, is what to weigh when an agent needs listed specialists with their own tools and system prompts, or has to message a helper again after reading its report. Those needs point to delegating to subagents.